**Add a website** (individual Claude plans) and **Additional allowed domains** (Team and Enterprise plans) extend what shell commands in a Cowork task can reach. They have no effect on connectors, desktop extensions or local Model Context Protocol (MCP) servers, because Cowork's network settings don't cover those. One possible exception involves MCP servers that a plugin adds, including the plugin's connectors: in setups where Claude starts them in the virtual machine (VM) or contacts them from it, the settings do apply.